**The `anthropic-beta` header and IAM on Claude Platform on AWS**

The `anthropic-beta` header does not change which IAM action a request needs on Claude Platform on AWS. Each action in the `aws-external-anthropic` namespace also authorizes requests that carry the header. For example, `CreateInference` authorizes `POST /v1/messages` with or without it. Beta variants of a route have no separate IAM action to grant.